**Q: Everyone here uses a Claude apps gateway, yet a few Claude Code startup events show a random-looking `user.id` and no `identity.source`. Bug?**

This is expected. Events that Claude Code logs before a developer signs in don't carry the gateway identity. When Claude Code opens a session signed out of the gateway, for example after the gateway ends the sign-in, the startup events logged before sign-in carry the anonymous `user.id` and omit `identity.source`. They include `managed_settings_resolved`, `plugin_loaded` and `mcp_server_connection`.

In a session signed in through `/login`, OpenTelemetry exports carry the identity provider's subject as `user.id` along with `identity.source: gateway-oidc`. A query that filters on `identity.source` will therefore miss those pre-sign-in startup events.